**I lead a small data team, and we'd love for people in other departments to answer their own data questions. What does the Blaze SQL plugin say it does for that?**

Company-wide self-service is what its Claude marketplace listing promises. The listing claims that BlazeSQL "turns Claude into an enterprise-ready AI Data Analyst for reliable self-service across your entire company." It credits three features for this: context management, observability and comprehensive access controls. Self-service in this sense is the arrangement you describe, where staff get answers from the data themselves. Blaze SQL is a plugin that lets Claude query a database or warehouse, and the terms "enterprise-ready" and "reliable" are the listing's own description of it.